**`build_graph_pipeline` and `summarize_ring` in the fraud-review example**

`build_graph_pipeline` is the Python builder for graph traversal in the Claude Cookbook's MongoDB Atlas fraud-review example for Claude Managed Agents. It uses MongoDB's `$graphLookup` stage to follow `sender.account_number` -> `recipient.account_number` links from a starting account and surface a network, such as a circular money-flow ring. `summarize_ring` then reduces the chain to signals including `network_size`, `circular_flow` and `suspicious_patterns`. The result is a relationship signal, deliberately separate from similarity ranking.

```python
graph_doc = next(
    iter(coll.aggregate(build_graph_pipeline("ACC-RING-A", collection=coll.name))), {"chain": []}
)
ring = summarize_ring(graph_doc, seed_account="ACC-RING-A")
```